`ncr-writeup`, part of Anthropic's Claude for Manufacturing plugin, writes the nonconformance report (NCR) on the plant's or the customer's controlled template and never in the house style. It reads the plant's vocabulary, sites, standards and template location from the `## Plant context` block, with the template captured during `onboarding`, the plugin's setup skill. As the skill puts it, a plant that says "traveler" gets an NCR that says traveler.